An engineer on a warehouse-inventory system is porting a Python prototype of a Claude Managed Agents integration to the company's Java service, with a Rust version planned next. He copied the Python SDK's `client.beta.agents` line across unchanged, and it doesn't match the Java client.

In the Anthropic Java and Rust SDKs, the beta Managed Agents API for agents is reached through method calls, so each step carries parentheses:

```
client.beta().agents()
```

The same form holds in both languages. The related Java classes and Rust types have names matching `BetaManagedAgents*`, meaning that they begin with `BetaManagedAgents`. Searching for that prefix turns them up. Java classes, builders and method signatures are in `anthropics/anthropic-sdk-java`, and Rust method signatures are in the `anthropics/anthropic-sdk-rust` repository.